Twelve skill references, meant to span the whole Netlify ecosystem, ship together in a single Claude Code plugin. The count of 12, the claim of full coverage and the description of the references as factual and up to date all come from the plugin's own listing on the Claude plugin marketplace. That listing is for Netlify Skills, which supplies Netlify platform knowledge inside Claude Code.